**How to time a latency change in a Claude API application**

Latency here means the wait before a task completes. These steps follow the measurement rules of `/claude-api latency-optimize`, the latency subcommand of the claude-api skill.

1. **Isolate the change.** Make one edit at a time, or save each as a separate patch, so that any one of them can be reverted without disturbing the rest. If a setting exists only to be measured, keep it in a test runner or behind a flag. Until a measurement exists, treat the edit as a proposal.

2. **Time both versions together.** Run the current setup next to the changed one in a single run, using identical tasks and the same client. A number saved from last week is not a valid baseline, since Claude API latency moves with traffic load and with the time of day.

3. **Run the project's eval.** An eval is the project's own test of answer quality. The change earns the word "win" only if two things are both true on this workload: the eval shows that quality held, and the timing shows that the wait went down. Caching, streaming and limits go through the same test, because workloads differ from one another.

4. **Check the gap against the noise.** When the two timings differ by less than their ordinary variation, write "can't tell". Should nothing tested prove worthwhile, write "no changes recommended". Each of those is a legitimate result.

5. **Label unchecked timings.** A project with no eval can still collect timings, but they must be marked "quality not checked", and the changes behind them remain proposals.